The last time Kofi assembled a catalog of Claude Code plugins, an error sent him editing the catalog file for an hour before he found that the plugin itself was broken. This time he wants to know early which piece is at fault.

When building a Claude Code plugin marketplace (a directory with a `.claude-plugin/marketplace.json` file plus the plugins it lists), the way to separate the two is to validate the plugin right after copying it in. Kofi points `claude plugin validate` at the plugin's new location:

```bash
claude plugin validate ./my-marketplace/plugins/my-first-plugin
```

On success, the last line of the output reads `✔ Validation passed`. That result shows the plugin is valid where it now sits, so any error that turns up later concerns the marketplace and not the plugin. Kofi then moves on to writing `marketplace.json`.